**Worked example: one new client in the Legal Clinic plugin**

This example follows a hypothetical student through three skills of Legal Clinic, a plugin listed in the Claude marketplace: client-intake, client-letter and client-comms-log.

*Intake.* A new client comes to the clinic, and the student uses client-intake. The skill structures the intake around practice-area templates, looks for issues that reach across practice areas, flags conflicts and gives the matter a triage classification. What comes out is a formatted case summary. The student's job is to analyze it, and the professor's job is to review it.

*A routine letter.* Suppose the student needs some papers from the client. A document request is one of the kinds of correspondence that client-letter produces from templates, along with appointment confirmations and brief "we filed it" updates. The letters use plain language, contain the required elements and go through supervision routing. The skill has a stated limit: it is not for substantive advice. If the client had asked for advice on the substance of the case, client-letter would be the wrong tool.

*The record.* A few days later the client leaves a voicemail about the documents. The student logs it with client-comms-log, which accepts calls, emails, texts, letters, in-person conversations and voicemails. Each case has its own record, and that record is append-only, meaning that entries are added to what is already there. An entry is dated and holds the direction of the communication, the medium, a summary and any action items. The skill works alongside /client-letter, and since letters are among the media it covers, the document request can be logged in the same record.